**Q: Our outreach campaign isn't getting many replies and I can't tell which step is the problem. Can the Enginy plugin for Claude diagnose it?**

The plugin has a skill for this, `campaign-performance-analyzer`. According to the Enginy plugin's Claude marketplace listing, the skill finds where a campaign loses prospects. It compares engagement and replies across the campaign's steps, identifies the weakest point, and helps choose what to test next. The analysis uses Enginy campaign data. For a campaign with several steps, the comparison points to the step that performs worst, and the follow-up is a choice of the next test to run.